**Eighteen equity research tools for Claude**

Eighteen tool names appear on one equity research listing in the Claude marketplace. Three begin with "watchlist": `watchlist-create`, `watchlist-list` and `watchlist-update`. Two begin with "proxy": `proxy-review` and `proxy-voting`. The other thirteen are `stock-lookup`, `market-quote`, `company-profile`, `primer`, `latest-period`, `earnings-price-reactions`, `competitive-landscape`, `value-chain`, `executive-bios`, `management-compensation-drivers`, `red-flag-governance`, `podcast` and `health`. All 18 belong to the Pinegap plugin for Claude.